**Decision guide: which `ant` CLI sign-in fits the job?**

The `ant` CLI for Claude Platform can authenticate in several ways. These questions narrow the choice.

**Is the workload interactive?** If it runs in CI, on a server or in a container, use Workload Identity Federation. The interactive `ant auth login` flow is designed for developing and scripting locally on your own machine.

**Do you need a second workspace or organization?** A profile is the named slot in which `ant` stores a sign-in, and it reuses the same organization and workspace each time you sign in under it. There are two ways to work elsewhere. One is a new profile, which the sign-in creates when the name doesn't exist yet:

```bash
ant auth login --profile work
```

The other is to change the organization or workspace on the existing profile and then sign in again.

**Are you managing the organization itself?** An ordinary sign-in works inside one workspace, while an admin sign-in can change things across the whole organization. Organization commands for the Admin API, such as `ant organization:users list` for listing members, call for the latest version of `ant`. Only someone with the admin role can sign in with the `org:admin` scope. The `--admin` flag requests that scope in addition to those a sign-in already asks for:

```bash
ant auth login --profile admin --admin
```

**Did that admin sign-in get rejected?** When the error reads `This organization doesn't allow signing in without an API key`, replace `--admin` with `--scope "org:admin"` and run the commands again. The token you get this way manages the organization but is unable to call Claude.